**Q: Doesn't an LLM judge fail any RAG answer that isn't nearly word for word the same as the reference? My bot tends to add examples.**

That isn't what happened in the recorded run of the Claude Cookbook guide "Retrieval augmented generation" (July 2, 2024), where Claude 3.5 Sonnet judged answers written by Claude 3 Haiku. The judge graded on substance. An answer passed when it carried the same core information as the reference and contradicted nothing in it. Added detail was accepted, and so were code examples: one answer about system prompts included code and was marked correct. A minor omission could pass too, as with an answer that gave the right release date and features but left out the tab names.